**Q: Linear quickstart, inbound side. What happens when someone mentions the agent?**

In the Linear × Claude Managed Agents quickstart from anthropics/claude-quickstarts, the @mention in Linear reaches the bridge's `/linear-webhook` route. That route calls `sessions.create` to start a Managed Agents session, attaches the routing metadata (`linear_session_id` and `linear_org_id`), and returns 200. Claude then runs to idle on Anthropic infrastructure. The code for this step is in `src/agent.ts`, which handles `sessions.create` plus the `user.message`, with the routing metadata. The reply travels back separately, through a `session.status_idled` event delivered to a different route, `/managed-agents/webhook`.